**I heard Claude Duet has dropped its waitlist. True? And can I get it in London?**

The first part is right. Anthropic announced that Claude Duet, its app in which Claude acts as a proactive agent for work, had left research preview and was available with no waitlist. That release covered more than 150 countries and four plans: Pro, Max, Ultra, and Team.

London was not part of that release. In the same announcement, Anthropic said it was working to bring Claude Duet to the EEA, the UK, and Switzerland next. As of that update, a subscriber in the UK was in a region that was planned to follow, alongside the EEA and Switzerland.